PDF support, combined with Claude's vision capabilities, is the route that the Claude Cookbook recommends for charts and graphs. Its recipe "Working with charts, graphs, and slide decks", published March 3, 2024, calls this the best way to pass such material to the Claude API: supply a PDF document containing the chart or graph, and add a text question about it in the same message. The recipe's Python code, which targets `claude-sonnet-5-5`, sends a page from Carvana's 2021 annual report with questions such as "What was CVNA revenue in 2020?"